**Q: In what order should a Zoom Contact Center integration do things, from startup to shutdown?**

The partner-built Zoom plugin for Claude, in Anthropic's knowledge-work-plugins repository, gives a seven-step canonical lifecycle for Zoom Contact Center integrations:

1. Initialize context.
2. Determine the active engagement context.
3. Build or initialize the channel service/client.
4. Register callbacks before launching the UI.
5. Start the channel view.
6. Process status and context events.
7. End and clean up.

Step 4 carries an explicit ordering rule: callbacks are registered first, and the channel view starts only afterward in step 5. The lifecycle belongs to an architecture pattern meant to work across Contact Center app, web, and mobile integrations.